**The position rule for `tool_removal`**

`tool_removal` takes a tool out of use during a Claude API conversation, and only two positions are valid for the system message that carries it: immediately before an assistant message, or as the final entry in `messages`. The block is part of mid-conversation tool changes, a beta turned on by `inline-tools-2026-09-15` or `mid-conversation-tool-changes-2026-07-01` and not supported on Claude Sonnet 5. This Python message withdraws `get_weather`:

```python
{"role": "system", "content": [
    {"type": "tool_removal", "tool": {"type": "tool_reference", "name": "get_weather"}},
]}
```